The usage report for a solar panel quoting agent on `claude-fable-5-2` does not add up. Its developer subtracts `thinking_tokens` from `usage.output_tokens` and finds more left over than the visible text seems to explain.

Part of the gap comes from progress updates (beta), the notes that Claude writes between tool calls. An update block displays a summary of the note, normally a sentence or two, and an app should not rely on that length. The note itself counts toward `usage.output_tokens` at its full length, and none of it is included in `thinking_tokens`. Measuring the visible summary therefore does not give the counted amount.

The full note is still of use to Claude. When the agent sends the update block back in a later request, Claude receives the entire note, even though the app only saw the summary.